Users of Carlos's reporting plugin keep leaving the project name blank and entering absurd retry counts. He has been checking their input inside his scripts.

Optional fields on a `userConfig` option, the prompted settings of a Claude Code plugin, handle these cases. With `required` set to `true`, the configuration dialog refuses an empty value. `default` supplies a string, number, boolean or array of strings when the user provides nothing. `min` and `max` bound a `number`. `multiple` allows a `string` option to hold an array of strings.

```json
{
  "userConfig": {
    "project": { "type": "string", "title": "Project", "description": "Project name", "required": true },
    "retries": { "type": "number", "title": "Retries", "description": "Retry count", "default": 3, "min": 0, "max": 5 }
  }
}
```

For a fixed set of choices, `options` lists the values a `string` accepts and shows them as a picker in `/config`. It requires Claude Code v2.1.271 or later, and users on earlier versions can't load a plugin that declares it.